A board member hears that the chief operating officer may hold an undisclosed stake in a supplier, and asks the general counsel what an inquiry would need to examine.

The general counsel can turn to the executive misconduct sources checklist, which Claude generates under the internal-investigation skill of the employment-legal plugin in Anthropic's claude-for-legal repository. It opens with the subject interview, then board and compensation committee records: relevant resolutions, minutes and approvals. The employment agreement and any amendments come next, followed by equity records (grants, exercises, vesting) and expense reports with approval records.

Email and messaging review covers the subject and relevant counterparties. Two items bear directly on the board member's concern: "Conflict of interest disclosures (or absence thereof)" and outside business activity records. The checklist adds witness interviews of direct reports, peers and board members, plus prior complaints or concerns raised about the subject.